**Allowing or denying web search in Claude Code settings**

Web search in Claude Code is permitted or blocked as a whole, because its permission rule accepts no specifier to narrow it. To block it, put the plain tool name in the `deny` list of a settings file:

```json
{
  "permissions": {
    "deny": ["WebSearch"]
  }
}
```

The same bare entry can go in `allow` instead. No other rule form exists for the `WebSearch` tool.